Someone debugging why a refused Claude API request was or was not tried again with another model should first identify which mechanism is in use, since each has its own rules. If the request sets the `fallbacks` field, the mechanism is server-side fallback. If the application uses the fallback middleware in a Claude SDK, the middleware's own retry rules apply, and the mechanism is client-side fallback.